A developer at an investment firm wants an automatic check that a batch of report charts is complete before the next stage begins. Step 6 (Quality Check) of Task 4 in the initiating-coverage skill, part of Anthropic's financial-services repository, runs a Python function called `verify_charts()` with three checks. First, it confirms that the four mandatory PNG files exist (charts 03, 04, 28 and 32), printing each size or marking it missing. Second, it counts files in the current folder that start with `chart_` and end in `.png`, against a target of 25–35. Third, it runs a file-size check. The count comes from this line:

```python
chart_files = [f for f in os.listdir('.') if f.startswith('chart_') and f.endswith('.png')]
```